Workspaces, API keys and service accounts are core Admin API resources that do not apply to a Claude Enterprise (claude.ai) organization. From that core set, such an organization works only with members, invites and organization info. Its credential differs from a Console Admin API key too: requests are authenticated with a key created in claude.ai, called an Enterprise Admin API key.